US, EU, JP, and AU are the four geographies for which Amazon Bedrock inference profiles apply to Claude in Amazon Bedrock. An inference profile routes requests across multiple AWS regions inside one geography. Its scope is wider than a single specified region and narrower than the global endpoint, which routes across all available regions.